**Compacting every session at 200K**

Oleksandr manages a mobile team and has been reminding developers in chat to keep their Claude Code conversations short. He would like terminal sessions to compact at the 200K boundary for everyone, with no reminders.

The team signs in through a Claude apps gateway, so a managed policy in `gateway.yaml` can set the auto-compact window, the size near which sessions compact. Put the variable in the policy's `env` block:

```yaml
managed:
  policies:
    - match: {}
      cli:
        env:
          CLAUDE_CODE_AUTO_COMPACT_WINDOW: "200000"
```

Claude Code applies this variable without showing the security approval dialog, so nobody is prompted. It applies to every model, including model IDs that end in `[1m]`. Without it, on Claude Code v2.1.334 or later, gateway terminal sessions on Opus 4.7 and later, Sonnet 5 and later, Haiku 5.5, and the Fable models compact near 400K tokens.